**Retiring a workspace that customers' tokens depend on**

Archiving a workspace revokes the customer OAuth tokens that run in it, so a Linked billing app (Claude Platform OAuth beta) must move them out beforehand. Customers with a refresh token move when their tokens are refreshed. Those without one move by repeating their approval with the same scope. Both actions come a few minutes after the app's default workspace has been switched and saved, which in turn requires the operator service account to belong to the destination. The switch itself is **Change workspace**, on the app's **Client authentication** tab in the Claude Console.